Cumulative signups do not support the line "Trusted by 10,000 companies"; what supports it is a real count of companies that trust the product now. A study or customer data, with the sample disclosed, is what stands behind "Saves 5 hours per week", and dated benchmark data with a disclosed methodology is what stands behind "50% faster than [competitor]". These pairings come from the marketing-claims-review skill in the product-legal plugin of Anthropic's claude-for-legal repository. It labels such measurable statements, which a reasonable person might rely on, specific factual claims.